The file that a small vendor sent to Ingrid, commercial counsel at a publishing house, is titled simply "Agreement" and lists no exhibits. The heading says nothing about whether it concerns services, software or confidentiality.

The `/commercial-legal:review` skill in Anthropic's Commercial Counsel plugin normally picks a review skill from an agreement's titles, and it has a fallback for exactly this example. When the structure remains genuinely ambiguous after the titles have been read, Claude is told to read the first two pages of the body to resolve the question, and then to stop and route. The look into the body is limited to those two pages and serves only to choose among nda-review, vendor-agreement-review and saas-msa-review. The full analysis comes afterwards, in the workflow of the skill or skills selected.